**Can Claude's web fetch in Claude Desktop on 3P go through our own MCP server? And would our egress allowlist still cover it?**

It can, but the allowlist won't apply. In the server's `managedMcpServers` entry, set `replacesBuiltinTools.WebFetch` to the name of a tool that returns a page as text; the tool receives the page's URL in an argument named `url`. Web fetch then gets every page through that tool. Unset, Claude Desktop keeps its own fetch.

```json
"replacesBuiltinTools": { "WebFetch": "fetch_page" }
```

The server decides what it reaches, because neither `allowedEgressHosts` nor the sandbox limits it. Set this on one server only, or web fetch turns off. Web fetch also stops for anyone who is given the server and has it turned off.